Skill authors who wanted their instructions to refer to the effort level in use got a way to do so in Claude Code 2.1.120 (April 28, 2026). The release let a skill's content name the current effort level through a variable, so the author did not have to write a fixed level into the text. The variable to put in the skill is `${CLAUDE_EFFORT}`:

```text
Effort for this session: ${CLAUDE_EFFORT}
```